**What is Chaser? I saw it among the plugins in the Claude marketplace.**

Chaser is a project management and task app that is native to Slack, meaning it runs inside Slack itself and not as a standalone application. Its entry in the Claude marketplace, where it appears as a plugin, sums it up as "Task management and project tracking inside Slack." The listing says Chaser is built for teams that already work in Slack, so the intended user is a group whose day-to-day conversations happen there and who want their tasks and projects tracked in the same place.